An office manager at a small accounting firm has been asked to register a domain for a new service line. She is willing to let an AI help, but she worries that a chat could put a charge on the company card.

With GMO Pepabo's MuuMuu Domain plugin for Claude, no card is charged from the conversation. When a user starts a purchase, the connector returns a secure checkout link instead of taking payment. The user opens that link and completes checkout personally on muumuu-domain.com, the site of the Muumuu Domain registration service, and the payment includes 3-D Secure. She can therefore search and compare prices in the chat, receive the link, and finish the payment herself on the site.